**Auditing an agent's toolset after unexplained blocks**

An agent doing routine work on Claude Fable 5.1 sometimes stops with `stop_reason: "refusal"`, and nothing in the user's request explains it. One thing to inspect is what the agent's tools hand back. A file-reading tool that returns contents as an encoded string, for example, may be the trigger: base64-encoded data entering the context through tool output can cause the model's safety classifiers to misfire. Taking such tools out is the recommended remedy.